`agent.thread_message_sent` and `agent.thread_message_received` report messages between threads in a multiagent session of Claude Managed Agents (beta). Both are read from the viewpoint of the thread whose stream carries the event: it either sent a message to another thread or had one arrive from another thread. On the primary thread, the sent event means that the agent the session runs passed a task or follow-up message to another agent, and the received event means that an agent sent it a report or question.